`retrieve` and `update` on `client.beta.organization.claude_tag.bundles.plugins` work as a pair in the Anthropic Python SDK. The first returns the `plugin_ids` of a Claude Tag Bundle, which loads plugins into Claude's Slack sessions. The second takes the full edited list, removes any plugin left out, and responds with the new list. Both belong to the beta Claude Tag API, for Claude Enterprise organizations only.

```python
client = anthropic.Anthropic()

current = client.beta.organization.claude_tag.bundles.plugins.retrieve(
    "capp_011CZkZjLP1cWxj5EtMmdgbq"
)

result = client.beta.organization.claude_tag.bundles.plugins.update(
    "capp_011CZkZjLP1cWxj5EtMmdgbq",
    plugin_ids=[*current.plugin_ids, "plugin_01Mr2wP7sU3aJ8vX5cY6nS9t"],
)

for plugin_id in result.plugin_ids:
    print(plugin_id)
```